The Up arrow took on a new job in Claude Desktop v6.28899.2 (2026-11-19) for third-party (3P) deployments. Pressed in an empty message box in Chat or Cowork, it moved focus to the last message. Bringing back the last prompt moved to Cmd+Up, or Ctrl+Up on Windows and Linux. With JAWS, Insert+3 had to be pressed first.